**Do I need a newer SDK to get orchestration mode?**

*Autocomplete in my Python `anthropic` client shows nothing called orchestration, so I assume I'm a version behind.*

There is no field to find, because orchestration mode isn't a Claude API parameter. It is a pattern you assemble in your own agent loop, in which Claude fans substantive work out to parallel subagents by default for a session. Three documented pieces make it up:

1. An effort level, such as `xhigh`, for the requests.
2. A mode reminder, delivered as a mid-conversation system message, that tells the model the mode is active. This needs a model and platform that support such messages.
3. Standing consent in the orchestration tool's description, which lets the model run workflows without asking while the mode is on.